Callum's print shop has its own `pdf` skill in the project's `.claude/skills/` folder for preparing proofs. Today he wants Anthropic's PDF instructions instead, but typing `/pdf` in his Claude Code terminal keeps running the shop's version. He is considering renaming his folder temporarily.

No rename is needed. A skill synced from claude.ai, meaning one that Claude Code downloads from the account, has a full name that works when its short name matches another command. Callum types `/` followed by that full name:

```
/anthropic-skills:pdf
```

This runs Anthropic's `pdf` skill. To find the full name of any other synced skill, he opens `/skills` in the terminal and looks at the skill's row labeled `claude.ai sync`.